**Comparing Fellow.ai's Described Uses With Its Tool Names**

The Claude marketplace page for Fellow.ai presents the product in two ways: a sentence about what a user can do with it, and a list of five tools. Setting the two side by side shows where their wording overlaps.

According to the listing, Fellow connects Claude to a user's meeting ecosystem and lets that user work with natural-language queries, which are requests written in everyday language. The listing names three uses. The pairings below rest on the words that the uses and the tool names have in common.

| Use stated on the listing | Tool names with matching words |
|---|---|
| Search transcripts | `search_meetings`, `get_meeting_transcript` |
| Pull key insights from summaries | `get_meeting_summary` |
| Track action items | `get_action_items` |
| Not among the three stated uses | `get_meeting_participants` |

Transcript search shares vocabulary with two tool names, since one contains "search" and the other "transcript." Summaries and action items each match a single name. The remaining tool, `get_meeting_participants`, refers to meeting participants, a subject that the three stated uses do not mention.

In the listing's own alphabetical order, the complete set of Fellow.ai tools is `get_action_items`, `get_meeting_participants`, `get_meeting_summary`, `get_meeting_transcript` and `search_meetings`. The page sums up the product with the tagline "Chat with your meetings to uncover actionable insights."